Status for streaming refusals on Claude Platform is set per API. The Messages API has the status Available, and Managed Agents has the status Beta. A streaming refusal is the stop that a safety classifier puts on a response while it streams, because of a possible policy violation. The difference in status doesn't change whether the behavior runs: it is always on in the Messages API and always on in Managed Agents, so handlers for either API need to detect it.